**`client.beta().sessions().create` with `.addResource(...)`: full Java call**

This call starts a Claude Managed Agents session (beta) with a GitHub repository mounted. Its builder chain sets the existing agent with `.agent(...)`, the environment with `.environmentId(...)`, async tools with `.asyncTools(...)`, the vault holding the GitHub MCP credential with `.addVaultId(...)`, and the repository with `.addResource(...)`.

```java
import com.anthropic.models.beta.sessions.BetaManagedAgentsGitHubRepositoryResourceParams;

var session = client.beta().sessions().create(SessionCreateParams.builder()
    .agent(agent.id())
    .environmentId(environment.id())
    .asyncTools(BetaManagedAgentsSessionAsyncToolsEnabledParams.builder().build())
    .addVaultId(vault.id())
    .addResource(BetaManagedAgentsGitHubRepositoryResourceParams.builder()
        .url("https://github.com/org/repo")
        .mountPath("/workspace/repo")
        .authorizationToken("ghp_your_github_token")
        .build())
    .build());
```